In traditional tool calling with the Claude API, the application has to turn each request from the model into a real function call. The Claude Cookbook's Python loop does this with a name-to-function dict built from the three functions of its mock expense API:

```python
tool_functions = {
    "get_team_members": get_team_members,
    "get_expenses": get_expenses,
    "get_custom_budget": get_custom_budget,
}
result = tool_functions[tool_name](**tool_input)
```

Here `tool_name` comes from `block.name` and `tool_input` from `block.input`, while `block.id` is kept as `tool_use_id`. The blocks themselves are found by walking `response.content` and testing `isinstance(block, (BetaToolUseBlock, ToolUseBlock))`, using types from the Anthropic Python SDK.